Last sprint, a team behind a travel-booking agent changed four things at once to cut spending. The bill dropped and some itineraries got worse, but nobody can say which change caused either result. They want a worked example of a more orderly approach.

Anthropic's cookbook "cost optimization on the Claude API" provides one. It is a runnable notebook that applies cost levers one at a time to a working agent and shows cost per task after each step. It lives at https://platform.claude.com/cookbook/cost-optimization-cost-optimization.

The levers on Claude Platform come in two kinds. Free wins, such as prompt caching and trimming tokens, cut spend without touching quality. Tradeoffs, such as model choice and effort, exchange cost for intelligence. The team can run the notebook, then repeat the method on their own agent: change one lever, record cost per task, and move to the next.